**Got my Zoom OAuth access token. Which endpoint returns the ZAK, and what scope?**

Send a `GET` request to the user token endpoint with `type=zak`, passing the access token as a bearer token. The required OAuth scope is `user:read:zak`. This is the call shown in the bot authentication reference of the Zoom plugin in Anthropic's knowledge-work-plugins repository:

```bash
curl -X GET "https://api.zoom.us/v2/users/me/token?type=zak&ttl=7200" \
  -H "Authorization: Bearer {access_token}"
```

The JSON response returns the ZAK token (Zoom Access Key, the credential proving a bot is authenticated as a specific Zoom user) in a `token` field:

```json
{
  "token": "eyJ0eXAiOiJKV1QiLCJhbGciOiJIUzI1NiJ9..."
}
```

The `ttl` query parameter sets the token's time to live, which is configurable. This example uses `7200`, and typical lifetimes are 1-2 hours.